**Q: Suggested patches from the Claude Security plugin get stamped "tested" or "untested" so I know how far to trust them, right?**

They don't. The plugin's patch specification says the trust label a user reads is always the panel's verification, never a "tested"/"untested" label. The label on a suggested patch is "verified by a panel of agents."

That panel has two members. One is the independent verifier. The other is a fresh reviewer who challenges the diff, looking for an attack path the change opens or a route it leaves open to the finding's exploit.

Test coverage is reported separately from the label. When the `untested` field is true, because no test in the project's own suite exercises the patched code, the patch carries a coverage notice.